**Q: How capable did Bridgewater say its Claude-based analyst tool was, compared with a human analyst?**

Aaron Linsky, CTO - AI/ML at the asset management firm Bridgewater Associates, compared it to an early-career analyst. In September 2023 he said: "Claude is the highly capable model behind our upcoming Investment Analyst Assistant on Amazon Bedrock, which is able to take basic instructions, generate Python code, work through errors, and output charts and tables much like a first or second-year analyst would". The comparison was Linsky's own, made while the Investment Analyst Assistant was still upcoming, and he did not name a Claude model version. The tool was intended to support junior members of Bridgewater's team.